**Retyping TypeScript code when Claude async tools meet a beta feature**

Once a TypeScript program that defers slow tool results also needs a beta feature like server-side `fallbacks`, it calls `client.beta.messages.create` and renames its types. Tool declarations use `Anthropic.Beta.BetaToolUnion`, and conversation messages use `Anthropic.Beta.BetaMessageParam`. Results, including those with `status: "running"`, are typed `Anthropic.Beta.BetaToolResultBlockParam`. Blocks in Claude's response become `Anthropic.Beta.BetaContentBlock`.

```typescript
const messages: Anthropic.Beta.BetaMessageParam[] = [
  { role: "user", content: "Run the tests of the api package." },
];
```